Because the Anthropic SDK prefers `ANTHROPIC_API_KEY` over federation, a service can keep calling the Claude API on its old key while its replacement is prepared. Set up the federation rule and check that it matches the workload's token. At this point `ant auth status` still reports the key. Next, strip the variable from CI secrets, container environments and shell profiles, and run the command again to see federation selected. Only once traffic runs on the federated token should the key be deleted at `platform.claude.com/keys/api-keys` in the Claude Console. That sequence is the no-downtime migration to Workload Identity Federation.